With `runner_pool_restricted`, a Claude Tag apply in Terraform fails because it would have changed or cleared the `ccpool_` ID of a restricted runner pool stored on a channel or workspace. A resource's first apply can trigger it, and so can applying `settings = {}`. Nothing that the apply tried to change on that resource gets stored. Set `environment_id` to the pool's ID to get past the error. The Claude Tag API is a beta available to Claude Enterprise organizations only.